Vanta is listed under Cybersecurity in Powered by Claude, Anthropic's curated list of businesses that use Claude. Its entry says that Vanta integrates with Claude via the Model Context Protocol, and that the purpose of the integration is to provide a natural language interface for compliance data.